**What is the `base-action` folder in anthropics/claude-code-action actually for?**

The `base-action` directory of the anthropics/claude-code-action repository holds the Claude Code base action, a GitHub Action that allows running Claude Code within GitHub workflows. Its README describes it as a thin wrapper that installs and runs Claude Code with the inputs you provide, so you can build any custom workflow on top of Claude Code. One warning comes with that: the base action does not enforce any trust boundaries on its own, and the caller is responsible for ensuring that the working directory and prompt are trusted. For workflows that process untrusted input, such as issues, fork pull requests or external comments, the README says to use `anthropics/claude-code-action` instead.